A database insert fails at an airline's data team because two columns were declared non-null. The developer modeled the table from one tidy sample of Claude session metadata.

The Compliance API's local session list (Claude Enterprise) returns a `data` array plus a `next_page` token, and some item fields can be empty:

```json
{
  "type": "compliance_local_session",
  "id": "clls_01HyLqMnOpQrStUvWxYzAbCd",
  "organization_uuid": "9a1e0000-0000-0000-0000-000000000000",
  "workspace_id": null,
  "user": {
    "id": "user_01HqRsTuVwXyZaBcDeFgHiJk",
    "email_address": null
  },
  "product_surface": "claude_code",
  "created_at": "2026-07-08T09:15:43Z",
  "updated_at": "2026-07-08T09:52:10Z",
  "tags": {}
}
```

`workspace_id` is `null` for a session with no associated workspace. `user.email_address` is `null` once the account is deleted or the user is no longer a member of an organization the key can read. `user.id` is always set, which makes it the dependable column for joins. `tags` is an object that may be empty or hold entries like `"cost_code": "CC-4410"`.